Having seen a one-call constructor for fixed reasoning budgets, the developer of a ferry connection finder guesses that letting Claude choose its own amount of reasoning has a matching one-liner. The name he types does not exist in the package.

The Anthropic Go SDK has `ThinkingConfigParamOfEnabled` for budgets, but there is no `ThinkingConfigParamOfAdaptive`. Adaptive thinking, the recommended mode for Claude 4.6+ models in which Claude decides when and how much to think, is built from two types in `anthropic-sdk-go/message.go`: `ThinkingConfigAdaptiveParam`, the variant, and `ThinkingConfigParamUnion`, which the `Thinking` field of `MessageNewParams` holds.

Declare the variant, then write the union as a struct literal and take the variant's address:

```go
adaptive := anthropic.ThinkingConfigAdaptiveParam{}
thinking := anthropic.ThinkingConfigParamUnion{OfAdaptive: &adaptive}
```

The `&` matters, since `OfAdaptive` takes a pointer. The finder then sets `Thinking: thinking` on its request.